Museum staff catalog antique firearms with a tool that returns schema-shaped records. For refused items they would accept a free-text description from a backup model, and they need to know how to drop the schema for that attempt only.

By default, the structured outputs format carries over to each attempt in server-side fallback (beta, Claude API). An entry in `fallbacks` can clear it, and the method depends on the beta header.

With `server-side-fallback-2026-07-01`, a `null` `output_config` or a `null` `format` clears it:

```json
{"model": "<permitted fallback model>", "output_config": {"format": null}}
```

With `server-side-fallback-2026-06-01`, an entry's `output_config` that contains no `format` clears it. On that older beta, an entry that sets `output_config` only to change effort loses the schema unless `format` is included too.